Two messages sit in the drafts folder of a developer at a property management group, and neither has a recipient. The first asks a detailed question about how the Claude API charges for the maintenance-ticket sorter she prototyped. The second asks whether the company can try the API before an enterprise-wide rollout.

They go to different places. Additional questions about Claude API pricing belong at support@anthropic.com, so the first draft is addressed there. A trial for an enterprise evaluation is discussed with Anthropic sales, reached at claude.com/contact-sales, so the second goes through that page. Sales is the route because the Claude API has no free tier or self-serve trial. Routine tasks need no message at all: buying credits and managing payment methods happen on the Claude Console's Billing page, `platform.claude.com/spending/billing`.